**Q: What should I audit in a Claude Haiku 4.5 codebase before pointing it at Claude Haiku 5.5?**

Search for three things, because each one returns a 400 on Claude Haiku 5.5.

First is `budget_tokens`. Replace it with adaptive thinking plus an effort level:

```json
"thinking": {"type": "adaptive"},
"output_config": {"effort": "medium"}
```

Second, look for sampling parameters set to non-default values, and remove them.

Third is assistant prefill, meaning a final `assistant` message that starts the model's reply for it. On Claude Haiku 5.5, end `messages` with a user turn and use structured outputs to get the format you want. Fix all three wherever they appear, since any one left behind still fails the Claude API request.